For `ant`, the CLI, authentication to Claude Models on Google Cloud (Anthropic managed) has no alternatives to choose from: the token always comes from Application Default Credentials (ADC). Three things that the SDK client accepts are missing from the CLI, namely a token provider, a Google credentials object, and a setting to skip authentication. On a development machine, prepare ADC first:

```bash
gcloud auth application-default login
```